**Briefing: Claude support for Apple's Foundation Models framework (June 8, 2026)**

**What was announced.** On June 8, 2026, Anthropic announced a new Swift package that adds Foundation Models framework support for Claude. The package lets Apple developers call Claude through Apple's framework when a workflow is more complex. Anthropic said the support would become available the day after the announcement.

**The framework it builds on.** Foundation Models is Apple's framework for reaching models natively from Swift. Anthropic's announcement called it very easy to use and said it can return typed Swift values through guided generation in as few as three lines of code.

**What changes for developers.** An app built on the framework gains a second place to send work. When a request calls for multi-step reasoning, code generation and more, the developer can hand it off to Claude. Claude's response can be streamed back into the same view, so the answer appears where the user was already looking.

**Where it runs.** Anthropic listed five Apple operating systems on which Claude support works through the Foundation Models framework:

- iOS 27
- iPadOS 27
- macOS 27
- visionOS 27
- watchOS 27

**Who supplies what.** The Foundation Models framework is Apple's, while the Swift package that connects it to Claude is Anthropic's release.